"The Claude stack on the buy side" is Chapter 16 of Anthropic's guide "The AI investment firm," and it matches Claude products to the groups inside an investment firm. Claude Code is for everyone who writes code. Investment and operations staff use the Claude app and Claude for Microsoft 365. Research works in Claude Enterprise with financial-data connectors. The Claude Agent SDK (software development kit) serves the agents that the firm builds itself.